A writing workbench lets authors pick a Claude model from a dropdown. The developer is adding a toggle that shows a short account of the model's reasoning before its feedback, and the toggle should be enabled only where it works.

The toggle maps to streaming thinking summaries on the Claude API, requested by setting `display` to `"summarized"` in the `thinking` field. These model IDs support it:

- Fable: `claude-fable-5-2`, `claude-fable-5-1`, `claude-fable-5`
- Mythos: `claude-mythos-5-2`, `claude-mythos-5-1`, `claude-mythos-5`, `claude-mythos-preview`
- Opus: `claude-opus-5-6`, `claude-opus-5-5`, `claude-opus-5`, `claude-opus-4-8`, `claude-opus-4-7`, `claude-opus-4-6`, `claude-opus-4-5-20251101`
- Sonnet: `claude-sonnet-5-6`, `claude-sonnet-5-5`, `claude-sonnet-5`, `claude-sonnet-4-6`
- Haiku: `claude-haiku-5-5`, `claude-haiku-4-5-20251001`

She can store these twenty IDs in a set and check the selected model against it. Two entries include a date suffix, `claude-opus-4-5-20251101` and `claude-haiku-4-5-20251001`, so her set should hold those full strings. The summary reaches the app in `thinking_delta` events.